A university administrator moved the Robotics Lab group to the top of a payment order list in Claude's settings. A researcher who is in both that group and the Faculty group still hits the same personal monthly cap as before, and the administrator can't see why.

Two separate settings are involved on Claude Enterprise plans. Pooled group budgets (beta) are shared monthly amounts for groups, and the Pooled budget priority card in Organization settings > Usage only decides the order in which those pooled budgets pay. It has no effect on which individual limit a person gets.

The personal cap is the member monthly limit. To choose which group's member monthly limit applies to a user in more than one group, the administrator uses the Member limit from groups setting under Spending defaults.